# Worked example: a trip abroad and a lost phone

Dana has a Max plan and uses Personal Finance, Claude's beta for reading bank accounts linked through Plaid. It is available on Pro, Max, and Ultra plans in the US only.

**The menu entry vanishes.** On her first day outside the US, Dana finds no "Personal Finance" in Claude's side menu. The usual causes are the wrong plan, a Team or Enterprise account, an app that needs updating, or an account where the feature isn't on yet. None fits her. The cause is her location, and a VPN connecting from another country would have the same effect. Her banks stay linked, and the entry reappears once she is back.

**The phone goes missing.** Dana loses the phone that has the Claude app. From her laptop, she manages her active Claude sessions and logs that device out.

**A bank ends access.** Home again, she opens Personal Finance and sees "Sign-in expired" on one bank. The other wording for this problem is "Claude's access to this bank has ended." In her linked accounts, she selects "Sign in again" on that bank and enters the same bank login she first linked it with. The page confirms with "Claude can read [bank] again," and her dashboard looks the way she left it.

**She asks a question.** On the web, Dana clicks her initials in the lower left corner and then "Get help." She describes the message she saw but omits her bank login and full account numbers, which shouldn't be given to anyone, Support included.